A catering company's developer needs somewhere to note that a logged sign-off has no counterpart in today's results. The Compliance API's daily Security posture check uses a placeholder, a record standing in for what one source lacks, kept apart from stored activities.

When the newest stored activity is `attested`, `changed`, or `renewed` and the response's `attestation` is `null`, two cases call for one:

- The activity has `accepted_risk`, and `status` is `passed`, `matches_profile`, or `exceeds_baseline`. The verdict is Expected; store the placeholder.
- No earlier decision-table row fits. The verdict is Look into, and the attestation was most likely cleared. After the next run that reads the organization shows it again, store the placeholder and flag it for review once.

Both placeholders are keyed on the control alone.